# Code review: a recurring metrics check in Claude Code

**The pull request.** It adds a skill (a reusable workflow file) and a usage note.

```
.claude/skills/metrics-check/SKILL.md
```

The skill tells Claude to use the `bq` CLI to pull signup metrics from BigQuery and summarize them. The usage note reads:

```
Start it on Monday and leave it for two weeks:
/loop 1h /metrics-check
```

**Comment 1, on the skill: approved.** Asking Claude Code to pull and analyze metrics with `bq` on the fly, with a BigQuery skill checked into the codebase, is a pattern that the Claude Code team uses. The idea also carries over to our other data stores, because it works for any database that has a CLI, MCP or API.

**Comment 2, on combining it with `/loop`: approved.** A skill plus a loop is the combination that the Claude Code team suggests experimenting with for common workflows. The syntax is right, with the interval first and the command second. It matches the team's own examples: `/loop 1h /pr-pruner` closes out stale PRs, `/loop 30m /slack-feedback` puts up PRs for Slack feedback, and `/loop 5m /babysit` addresses review, rebases and shepherds PRs.

**Comment 3, on "two weeks": change requested.** `/loop` schedules a task for up to 3 days at a time, so one invocation cannot cover two weeks. It also runs locally, on the machine of whoever starts it. Please state both limits in the note:

```
Runs locally, for up to 3 days at a time:
/loop 1h /metrics-check
```